**Q: My Claude Sonnet 5.6 requests started failing on a data retention requirement after I added Claude Opus 5.6 as the advisor. Is there a substitute, or must I rethink the model pairing?**

Change the advisor to Claude Opus 5.5 (`claude-opus-5-5`) and leave your executor alone. Claude Opus 5.6 is a Covered Model, which means it needs 30-day data retention, even as an advisor, unless your organization qualifies to use it with zero data retention. Claude Opus 5.5 isn't a Covered Model.

The pairing survives the swap because Claude Opus 5.5 can advise the same executors as Claude Opus 5.6, Claude Sonnet 5.6 included. In the Messages API's beta advisor tool, the edit goes in the `model` field inside the tool definition, not in the top-level `model`, which names the executor.